Claude Opus 4.1 is retired on the Claude API and the other Anthropic-operated platforms, and Claude Opus 4.5 is deprecated on those same platforms. Neither status automatically describes Amazon Bedrock or Claude Models on Google Cloud (Google managed), because both of them set their own retirement schedules. Both models have a minimum cacheable prompt length for prompt caching where they are available: 1,024 tokens for Claude Opus 4.1 and 4,096 tokens for Claude Opus 4.5.